**Four ways an AI assistant can fall short**

Stale information, a convincing but invented source, more material than the model can take in at once, and trouble with a complicated chain of reasoning are problems to watch for when working with an AI assistant. They correspond to knowledge cutoffs, hallucinations, context window size and complex multi-step reasoning. All four are among the present limitations of generative AI, the category that includes Claude and other large language models.